Prerequisites for workload authorization grants (WAG), a Claude Managed Agents beta on the Claude API, number four:

- Access for your organization, requested at claude.com/form/workload-authorization-grants.
- An MCP server that supports WAG, confirmed in that server's documentation.
- An agent that declares the MCP server.
- Permission to create vaults and credentials in the workspace where your agents run.

With these in place, the agent can be set up to call the OAuth-protected server under its own identity.